**Q: I assumed that every tool on my Python MCP server needs a definition written out by hand. Is there a less tedious way?**

Yes. The `MCPServer` class in the Python SDK for the Model Context Protocol (MCP) generates tool definitions automatically from your Python type hints and docstrings. Tools are the functions that the LLM can call, with user approval, and this automatic generation makes them easy to create and maintain.

With SDK 2.4.0 or higher, you create the server like this:

```python
from mcp.server import MCPServer

mcp = MCPServer("weather", version="1.0.0", subscriptions=False)
```

Since the hints and docstrings are the raw material for the definitions, give each tool function accurate type hints and a docstring that says what it does.